Katherine Mohrig, who leads Accenture's engagement with Cox Communications, described how Claude Code changed the pace of building there. "Only about 25% of our time is spent on actual development," she said in a Claude customer case study dated June 29, 2026. Most of the team's effort, by her account, went to data enrichment, validation and cleansing, to security gateways, and to partnering with the business for testing and buy-in.